**`cli_path` pointing at a missing file**

`cli_path` is the `ClaudeAgentOptions` setting in the Python Claude Agent SDK that gives the location of the Claude Code CLI:

```python
ClaudeAgentOptions(cli_path="/your/configured/path")
```

When no file exists at that location, connecting fails with a `CLINotFoundError` whose message repeats the configured value:

```
Claude Code not found at: /your/configured/path
```

The fix has two checks. Confirm that the file exists, and confirm that it is the `claude` executable.